Empty values should drop a model out of a search without crashing it. Take a search of the Claude Models API, in the Anthropic Python SDK, for models with adaptive thinking and a context window of at least 200,000 tokens. A model lacking capability data is passed over by starting the condition with `m.capabilities and`. An empty context window value is made safe to compare by writing `(m.max_input_tokens or 0)`.

```python
for m in client.models.list():   # client: Python SDK client
    if (m.capabilities
            and m.capabilities.thinking.types.adaptive.supported
            and (m.max_input_tokens or 0) >= 200_000):
        print(m.id)
```